Priya supervises a customer support team and owes her director a status update each week. She keeps redescribing the layout from memory, and some Fridays she forgets to begin until late afternoon.

Two tips for recurring reports in Anthropic's Claude Cowork product guide address this. One is to build the template once and reuse it every week. Claude Cowork's draft matches the template's structure, and the guide's example keeps that file at `~/Reports/weekly-template.md` and asks for the update in its format.

The other is to use scheduled tasks, which have Claude Cowork start the draft automatically. The guide suggests every Friday morning, so that the draft is already waiting. With both in place, Priya writes the layout a single time and finds a draft ready when she sits down on Friday.